**Q: For a fully automated Zoom provisioning job, I'm leaning toward `autoCreate` so that nothing hangs on someone opening an email. Sound choice?**

Yes, that matches the first best practice in the Zoom plugin's "User and Meeting Creation Chain" guide, from the anthropics/knowledge-work-plugins GitHub repository: use `autoCreate` for automation, because it avoids waiting for email activation. `autoCreate` is one of the four `action` values for `POST /users`, alongside `create`, `custCreate` and `ssoCreate`. The guide describes it as creating a pre-activated user with immediate activation, best suited to automated systems. With `create`, by contrast, Zoom sends an activation email and the user becomes active by clicking the link in it.